Not every PDF request that works for message creation on the Claude API can be counted as written. If the document is supplied through a `url` source or a `file` source, the size check fails with an `invalid_request_error`. What works is embedding the PDF's bytes as a base64 string in the `document` block, subject to the Messages API's usual PDF requirements. This narrower set of accepted sources belongs to the token counting endpoint, `/v1/messages/count_tokens`, which estimates input tokens before a message is sent.